**Why a block on `www.example.com` misses `example.com`**

An agent can still fetch from `example.com` when the only host its `web_fetch` entry blocks is `www.example.com`, provided nothing else restricts the tool. Claude Managed Agents (beta header `managed-agents-2026-04-01`) reads the leading `www.` as a subdomain like any other, and coverage never extends up to the bare domain. Writing `example.com` instead takes in both forms. The same reasoning holds for permitting hosts, because `allowed_domains` and `blocked_domains` share one matching rule on `web_search` and `web_fetch`.